`runner.add_tools()` and `runner.remove_tools()` change the available tools during an Anthropic Python SDK tool runner run by sending the change as a message. They rely on the `inline-tools-2026-09-15` beta, which the runner doesn't add for you, so pass `betas=["inline-tools-2026-09-15"]` to `client.beta.messages.tool_runner()`. The methods exist because changing the `tools` param in the middle of a conversation misses the prompt cache for everything sent so far. With them, `tools` goes out on every request exactly as you first passed it.